The `aquery` method of LlamaIndex's `SubQuestionQueryEngine`, awaited in Python, can log sub-answers in a different order from the sub-questions it generated. The Claude Cookbook notebook "SubQuestionQueryEngine" (March 1, 2024), configured with Claude Opus 5.5, shows this with two tools, `uber_10k` and `lyft_10k`, that each search one company's 2021 10-K filing.

```python
response = await sub_question_query_engine.aquery("Compare the investments made by Uber and Lyft")
```

The sub-questions are listed as Uber, Uber, Lyft, Lyft. The answers arrive as `uber_10k`, `lyft_10k`, `uber_10k`, `lyft_10k`.